Fresh credits from a Claude Team plan billed on the 9th show up in the linked Console organization shortly after that payment is processed, since included Claude API credits on Max, Ultra, and Team plans follow the billing cycle (annual plans get them monthly). One figure ignores the billing date. It started over on the 1st and will start over again on the 1st of the next calendar month: the organization's monthly spend cap.